**Q: Who kicks off pagination in MCP? Does the client have to ask for it somehow?**

The server starts it. In the Model Context Protocol (MCP), pagination begins when the server answers a list request, such as `prompts/list`, with a response that contains the current page of results and an optional `nextCursor` field. The server includes `nextCursor` if more results exist. The client's first list request carries no cursor at all. Once a response arrives with `nextCursor`, an opaque string that marks a position in the result set, the client can continue by sending that string back in another request.